**Q: I heard Claude for M365 stores crash-detection data for every pane. Is that still true, and what's in it?**

That applied to versions of December 3 to 7, 2026. They kept one record in the `claude-office-inflight` store for each open pane and left one marker in local storage for each pane that closed. A record included a random ID, the Office app, load and update times, whether the pane was visible, and what it was doing, including the name of a running tool call. A marker held only the random ID. Neither held document, conversation, or account details.

Current versions keep neither. They delete any they find each time a Claude for M365 add-in that uses the same store opens.